When Claude searches a user's previous conversations, one type of chat contributes nothing to what it finds. That type is the temporary conversation marked with a black border, known as an incognito chat. A user who wants Claude to be able to find a discussion later through past-chat search should hold it in a chat that stays in chat history, because Claude doesn't draw information from incognito chats during those searches.